**GDPR as a reference point in Anthropic's compliance-check skill**

The compliance-check skill in the legal plugin of Anthropic's knowledge-work-plugins repository uses the EU's General Data Protection Regulation (GDPR) as a yardstick for some other laws. It describes UK GDPR as the United Kingdom's post-Brexit version, overseen by the ICO and similar to EU GDPR, with UK-specific adequacy. Brazil's LGPD is likewise called similar to GDPR. The skill adds that LGPD requires appointing a Data Protection Officer (DPO) and that the National Data Protection Authority (ANPD) enforces it. South Africa's POPIA is described on its own terms: the Information Regulator oversees it, and registration of processing is required.

GDPR also frames the skill's review of a Data Processing Agreement or Data Processing Addendum (DPA), the document under which a processor handles personal data for a controller. The checklist starts from five elements required by GDPR Article 28. A reviewer verifies the scope and term of processing (subject matter and duration), what processing will occur and why (nature and purpose), the type of personal data, the categories of data subjects, and the controller's obligations and rights.

The UK appears again in the checklist's transfer items. When UK personal data is in scope, the DPA should include the UK International Data Transfer Addendum. Adequacy matters here too: a transfer to a country without an adequacy decision should have a completed transfer impact assessment, plus technical, organizational or contractual supplementary measures for any gaps that the assessment finds.

The skill states that it does not provide legal advice and that regulatory requirements change frequently.